**Decision guide: matching a Meta advertising problem to a skill in Meta Ads Skills - Automations.app**

First check that the problem lies within the plugin's scope. The twelve skills in Meta Ads Skills - Automations.app, a Claude marketplace plugin, address Business Portfolio, placements on Facebook and Instagram, creative QA (quality assurance), Meta Pixel and Conversions API, catalog ads, lead quality, attribution, and experiments. Three of those areas map to skills as follows.

**If Meta's conversion figures need squaring with other records,** choose `meta-ads-attribution-reconciliation`. It takes Meta-attributed conversions and reconciles them with analytics and with the CRM (customer relationship management system). The method rests on explicit windows, conversion definitions, and time zones.

**If dynamic creative tests are coming up for catalog ads,** choose `meta-ads-catalog-ads` and use it before the tests. It reviews feed health, item-set eligibility and product ID joins for Meta catalog ads.

**If ad variants will run in more than one placement,** choose `meta-ads-creative-placement-qa`. It handles both the planning and the QA of Meta creative variants for feeds, Stories and Reels. The skill does not take for granted that a single crop or format suits every placement.

The last two choices both mention creative, so the distinction lies in what gets examined. The catalog skill looks at the feed, item sets and product IDs ahead of dynamic creative tests. The placement skill looks at the creative variants themselves.